A finance analyst's skill included a file with a stored hash, and it failed after she saved it in Claude Desktop. Her administrator switched off the automatic check of user skills, expecting the old file to come back, but the skill stayed broken.

That result is expected in Claude Desktop on third-party (3P). Skill scanning changes some characters in the text files of a skill or plugin that gets **Pass** or **Caution**, and the app doesn't keep the originals. Turning scanning off therefore restores nothing. The fix starts from the analyst's own copy: while scanning is off, she uploads that copy of the skill again, and Claude Desktop saves it unchanged. The same route works for a plugin that a scan altered. Both conditions matter, since she needs her own unmodified files and scanning must still be off during the upload.